**API versions behind `build-zoom-rest-api-app`**

`build-zoom-rest-api-app` is a skill in the partner-built Zoom plugin of anthropics/knowledge-work-plugins that serves as a reference for server-side Zoom integrations. It declares its basis in one line: "Based on Zoom REST API v2 (current) and GraphQL v3 (beta)". The REST API at version 2 is therefore what the skill labels current, and Zoom's GraphQL interface at version 3, an alternative query API, is what it labels beta.